**Design note: session and agent behavior in a Claude Code rollout**

This note records which Claude Code keys shape how sessions start, run and communicate, and where each key is stored.

**Startup.** Three preferences belong to the global config `~/.claude.json` and stay out of settings.json files. `defaultToAgentsView` makes `claude` with no arguments open agent view instead of a new conversation. `claudeInChromeDefaultEnabled` starts sessions with Chrome integration on, in the interactive CLI and the VS Code extension. `diffTool` decides whether Claude's proposed file changes stay in the terminal or open in the diff viewer of VS Code or JetBrains.

**Feature switches.** Any settings file (user, project, local or managed) can hold `disableAgentView`, which turns off agent view together with background agents. The same scope applies to `disableAutoMode` (auto mode leaves the permission mode cycle), `disableBundledSkills` (bundled skills and bundled workflows are off) and `disableDeepLinkRegistration` (the `claude-cli://` handler is not registered).

**Messages between sessions.** `crossSessionInbound` offers three treatments of cross-session messages: deliver them, show a notice without delivering them, or refuse them. It is valid in any settings file.

**Forwarded dialogs.** When a dialog is forwarded to Remote Control or an SDK host, Claude Code waits for an answer and then cancels the dialog. `dialogExpiry` sets the length of that wait and can be placed only in user or managed settings.

**Desktop sessions.** `disableDesktopLocalSessions` is for managed settings alone, the ones the organization deploys. It ends Desktop Code sessions that run on the device, while cloud sessions and SSH to other hosts continue to work.